Six event names describe a streamed text reply from the Claude Messages API, which uses Server-Sent Events (SSE). Names beginning with `message_` refer to the whole message and sit at the edges of the stream. Names beginning with `content_block_` refer to one content block and sit in the middle. `message_start` comes first, the block goes from start through delta to stop, and then `message_delta` precedes the final `message_stop`.

```
message_start
  content_block_start
  content_block_delta
  content_block_stop
message_delta
message_stop
```